security-guidance is an official Claude Code plugin for security awareness. It warns about security issues when editing. The claude-automation-recommender skill, which analyzes codebases and recommends Claude Code automations, lists the plugin under Learning & Guidance in its plugins reference and recommends it when a project contains security-sensitive code.